**Q: Seeing `headersHelper not run` on stderr from `claude -p`. Is the MCP server disabled?**

No, Claude Code still connects it, but without the dynamic headers. A `headersHelper` is the shell command that generates headers at connection time. For a server in a project `.mcp.json` or at local scope, Claude Code skips that command until you trust the project folder where the server is declared, and connects with the static `headers` from the server's configuration alone.

In a `claude -p` or SDK session, Claude Code prints one `headersHelper not run` line per affected server to stderr, and that line tells you how to grant the trust. Trusting a parent folder won't clear it, because the trust has to cover the project directory itself.